Priya, a marketing coordinator, wants to see which Claude add-ons suit her line of work, but scrolling one long mixed list tells her little, and she can't tell what kind of thing each entry is.

Claude's Plugins page has tools for this. Categories let her browse plugins by topic, department, industry, or everyday life. Quick filters cut the list down to skills or to connectors, and every card shows which type it is. When she clicks into an item, plugins and connectors open on the same detail page layout, so there's one format to learn.

The page is on the web and in the Claude Desktop app. Free, Pro, Max, and Ultra plans have it now, Team plans start receiving it November 30, 2026, and Enterprise plans follow in later weeks.